**Q: I'm guessing that building a whole deck with Claude eats into my normal usage limit, and faster than chatting does. True?**

True on both points. Artifacts count toward your plan's usage limits, like the rest of your work with Claude. That covers work made with Claude Design, Claude Slides, and Claude Docs.

Size matters as well. Larger requests, such as a full deck or a full design, use more of your limit than a typical message does. Anthropic directs users to its Help Center for current details on how usage limits apply.